The numbers don't add up at a walking-tour company. Its Ruby script sent Claude 120 stop narrations as a Message Batch, and the log shows 112 successes and 3 errors. Five requests are simply absent.

The script's `case` statement knows only two outcomes, and the Claude Ruby SDK has four result types. Alongside `:succeeded` and `:errored`, an entry can be `:canceled` or `:expired`. An `else` branch catches both and prints which one applies.

```ruby
client.messages.batches.results_streaming(batch.id).each do |entry|
  result = entry.result
  case result.type
  when :succeeded
    puts "[#{entry.custom_id}] #{result.message.stop_reason}"
  when :errored
    puts "[#{entry.custom_id}] #{result.error.error.type}"
  else # :canceled or :expired
    puts "[#{entry.custom_id}] #{result.type}"
  end
end
```

Now any canceled or expired tour stop shows up under its `custom_id`. The stop reason is logged for successes because that type includes refused and cut-off replies.